Two session outcomes worth watching in Claude Managed Agents, a beta feature, are hitting a budget and terminating. Each has its own webhook. To hear about a session that has reached its budget, subscribe to `session.budget_reached`. To hear about one that has terminated, subscribe to `session.status_terminated`. Going idle is a separate condition with a separate webhook, `session.status_idled`.